**`IZoomVideoSDKVideoHelper` video preview**

`IZoomVideoSDKVideoHelper`, obtained from `sdk->getVideoHelper()` in the Zoom Video SDK for Windows, offers a video preview option that works for self video only. Its `startVideo()` method starts transmission, and `startVideoCanvasPreview` renders the preview into a window handle with a chosen aspect and resolution. The Zoom plugin's Windows Video SDK skill shows it as follows:

```cpp
IZoomVideoSDKVideoHelper* videoHelper = sdk->getVideoHelper();
videoHelper->startVideo();  // Start transmission

// For preview rendering
videoHelper->startVideoCanvasPreview(selfVideoHwnd, aspect, resolution);
```